The quickdesign skill (anthropics/claude-plugins-community) tells Claude how to turn a user's wording into a `--style` preset for `quickdesign video subtitle`. If the user says nothing specific about style, Claude omits `--style`. "TikTok-style", "creator selfie" or "single word pop" selects `tiktok`, and "clean", "professional", "minimal" or "editorial" selects `minimal`. "Music video", "lyric video" or "karaoke" selects `karaoke`, while "punchy", "attention grab", "hook style" or "viral" selects `reels-pop`.